An online bookstore runs a Go backend that asks Claude for short product blurbs. The team has two networking wishes: to run a piece of shared code around its requests, and to use an HTTP client that it builds itself. One engineer has proposed forking the library.

No fork is needed, because the Anthropic Go SDK exposes both as options. `option.WithMiddleware` adds request middleware, which suits the shared code. `option.WithHTTPClient` swaps out the default `http.Client` for one that the application supplies.

```go
client := anthropic.NewClient(
	option.WithHTTPClient(&http.Client{}),
)
```

Replacing the client also matters for long waits. The SDK's default HTTP client gives up on response headers after at most 10 minutes, even when a request timeout is set. Waiting longer requires passing a client such as `&http.Client{}` as well.